**I added a Deny for `CreateInference` to a role on Claude Platform on AWS. That shuts off its model usage completely, doesn't it?**

Not by itself. `CreateInference` authorizes `POST /v1/messages`, while batch creation at `POST /v1/messages/batches` is governed by a separate action, `CreateBatchInference`. A Deny on one has no effect on the other, so a role that is allowed batches can still reach a model that way. Preventing all model calls takes a Deny on both:

```json
{
  "Version": "2012-10-17",
  "Statement": [
    {
      "Effect": "Deny",
      "Action": [
        "aws-external-anthropic:CreateInference",
        "aws-external-anthropic:CreateBatchInference"
      ],
      "Resource": "*"
    }
  ]
}
```